To remove the encryption key of a single region on a user profile while keeping customer-managed keys on, map that region code to `null`. To assign a key, map the code (for example `us` or `eu`) to an External Key ID beginning with `ekey_`. Regions that go unmentioned retain their keys. An enabled control cannot be left with no keys: one region at minimum needs one. This optional map is `external_key_ids`, sent under `"cmek": {"type": "enabled"}` to the beta Claude API endpoint Update Google-Managed Data Controls, which governs Claude on Google Cloud's Agent Platform.